**Q: We swap Claude models fairly often and never send an effort value. Anything wrong with letting the API choose?**

The request will work, since the model's default level applies when no value is sent. The trouble is that the default differs by model, so a model swap can change your effort level without any edit on your side. The best starting point also depends on the model and the workload. Claude Sonnet 4.6, for instance, defaults to `high`, yet `medium` is the recommended level for most applications on it.

State the level yourself on each Messages API request. In the Python SDK:

```python
output_config={"effort": "medium"}
```